**Q: I've used npm for years. Does `version` on a Claude Code plugin dependency take the same range syntax, and is there anything else I need for it to work?**

The syntax will be familiar: `version` takes a node-semver range. Examples include `~2.1.0`, `^2.0`, `>=1.4`, and `=2.1.0`.

```json
{ "name": "db-migrate", "version": "^3.0" }
```

The part that differs from npm is how a range resolves. For a git-backed dependency, Claude Code resolves the constraint against git tags on the repository that hosts the plugin. That means the dependency's maintainer has to tag releases. Before you add a constraint on a git-backed plugin, check that its maintainer actually tags them.